# Questions and answers: moving Claude Desktop devices to the Enterprise Admin Console

**Can I get the configuration out of Claude Desktop itself?**
Yes, from the in-app configuration window. On the workstation where you built the configuration, use **Export > JSON config**. On a device that an MDM profile or registry policy configures, use **Export > JSON config (redacted)**, available in Claude Desktop 4.23118.0 or later.

**Is the redacted file free of secrets?**
Not necessarily. Masking covers the values of API key, token, and header settings. Read through the URLs, arguments, and text fields for other secrets before uploading or sharing it.

**Where does the file go?**
In the Enterprise Admin Console, go to **Organization settings > Desktop 3P > Connection**, click **Import configuration…**, and either choose the file or paste its text. Review the changes, make sure no request header holds a secret, and click **Replace configuration**.

**Does the console store everything in the file?**
No. It lists the values it can't store, such as API keys and bootstrap keys. If the file's connection is something it can't store, it keeps the connection you already saved.

**Does the whole managed profile have to go?**
You can keep a profile that sets only app-behavior keys and `forceLoginOrgUUID`. Devices that need a network proxy keep the network proxy keys.

**What do users do at the end?**
They sign in to Claude with their work email address and restart the app. A user whose device was configured in the app signs out and chooses the Anthropic sign-in option.